The control inventory is one of four compliance tracking components in the compliance-tracking skill of Anthropic's Operations plugin (GitHub repository anthropics/knowledge-work-plugins). It has three tasks. It maps controls to the requirements of a compliance framework, it documents the owner and the evidence for each control, and it tracks how effective the controls are.